**Why another session hasn't seen a memory change yet**

An agent edits a file in its memory store (the beta, cross-session document collection in Claude Managed Agents), yet a second session sharing the store still reads the old text. If the writing session runs on your own infrastructure, the edit may simply be waiting for a sync, which is the only moment changes travel to the store. Self-hosted sandboxes work from a local copy that the worker synchronizes, with no live mount. Claude Platform on AWS and Claude Models on Google Cloud (Anthropic managed) don't support memory stores for self-hosted sessions.